The plugin-structure skill in Anthropic's plugin-dev plugin (claude-plugins-official repository) describes three common layouts for Claude Code plugins. The minimal plugin is a single command with no dependencies. The full-featured plugin is complete, with all component types. The skill-focused plugin provides only skills. Whichever layout an author picks, it includes the manifest, the file holding the plugin's metadata and configuration, at the same location:

```
.claude-plugin/plugin.json
```